**Q: The refused response had already used server tools. If the credit token is rejected, is it safe to just resend without it?**

Don't do it automatically: a retry with no token would run the server tools a second time. In fallback credit recovery (Claude Platform beta, header `fallback-credit-2026-07-01`), add the tokenless attempt only when the refused response contains no `server_tool_use` or `mcp_tool_use` blocks. In this Python SDK snippet, `attempts` is your list of (messages, token) retries:

```python
types = {block.type for block in response.content}
if types.isdisjoint({"server_tool_use", "mcp_tool_use"}):
    attempts.append((messages, None))
```

When either block type is present and the retries with the token are rejected, let the 400 error reach your application code. It can then show the cost or ask before running the tools again.